**One line out, two lines in: dropping the thinking budget in Python**

A developer has a `client.messages.create` call for `claude-sonnet-4-6` with `max_tokens=16000` and wants to stop using the budget-based thinking that is deprecated on Claude Sonnet 4.6. The argument to remove from the Python call is:

```python
thinking={"type": "enabled", "budget_tokens": 10000},
```

These two arguments go in its place:

```python
thinking={"type": "adaptive"},
output_config={"effort": "high"},
```

No token count for thinking appears in the new version; an effort level governs how deeply the model thinks. The old form is extended thinking, and the new form is adaptive thinking, controlled through the Messages API's `output_config.effort`.